The `anthropic-version` header on an Anthropic Rust SDK client must be set to `bedrock-2023-05-31` for calls to Claude models numbered 4.6 or lower on Amazon Bedrock's `bedrock-runtime` endpoint. Those models don't support API version `2026-10-21` on Bedrock and can return a 400 error when a request sends it. SDKs such as Python and TypeScript avoid this by installing an earlier major version. The Rust SDK has no version that predates `2026-10-21`, so the header is the way to do it.